**What information about the agent do I get on a Bedrock Managed Agents thread?**

The `agent` field on a session thread in the beta Managed Agents API on Amazon Bedrock is a `BetaManagedAgentsBedrockSessionThreadAgent` object with `type: "agent"`, a snapshot taken at thread creation. It gives the agent's `id` and human-readable `name`, a `description` and a `system` prompt (each null if unset), and the `model` the agent uses. Three arrays describe its capabilities: `mcp_servers` for the MCP servers it connects to, `tools` for its tool configurations, and `skills` for the folders of skills available to it, with `{session_id}` filled in. Finally, `version` is a number saying which version of the agent the snapshot came from.